**Q: What failure case do people forget when they switch a Claude API call from waiting for the reply to streaming it?**

Partial responses. A stream delivers the answer in pieces, and if it's interrupted partway, your application may be left with incomplete content: the text collected so far, without the rest. Code that consumes the stream has to handle that case and shouldn't assume the accumulated string is the whole answer.

Two signals help. In the raw Server-Sent Events stream, `message_stop` fires once at the end to mark the message complete. In the TypeScript SDK, `await stream.finalMessage()` returns the complete `Anthropic.Message` and handles completion, error and abort states internally.